**Q: Is there some way to make Claude less wordy and cheaper on easy requests without switching to a smaller model?**

Yes. Claude Platform has an effort parameter, which controls how many tokens Claude spends on a response. With it, one model can cover both your quick jobs and your demanding ones, because you choose the balance between thoroughness and token efficiency yourself. Turning effort up spends more tokens and buys more capability. Turning it down gives up some capability in exchange for responses that arrive faster and cost less. In the Messages API the setting is `output_config.effort`, and its levels run from `low` through `medium`, `high` and `xhigh` to `max`, though not every model supports the top two.